A property-management startup runs a small agent that files maintenance tickets, and its prompts hover around 2,000 tokens. The founder notices that on Claude Haiku 4.5 the repeated instructions are billed at the full input price on every call, as if nothing were being reused.

The likely cause is the minimum cacheable prompt length. Prompt caching, which lets repeated context be read from a cache instead of billed as fresh input, needs a prompt of at least 4,096 tokens on Claude Haiku 4.5. On Claude Haiku 5.5 the minimum is 512 tokens, so a 2,000-token prompt qualifies there.

Anthropic saw the same effect in its internal task set run as Claude Managed Agents sessions: Claude Haiku 4.5 left 80% of its requests uncached, and each of those had a prompt of about 4,100 tokens or fewer. The founder should test the ticket agent on Claude Haiku 5.5.